Several people on a marketing team have switched on the setting that brings Cowork's features into their claude.ai chat. Their administrator wants to see what they did while it was on, with conversations separated from Cowork work.

That mode is called Chat and Cowork unified, and the Claude API's beta List User Activity endpoint (`GET /v1/organizations/analytics/users`) reports it in the optional `chat_cowork_unified_metrics` field. The endpoint is for Claude Enterprise organizations and requires an API key with the `read:analytics` scope. The field holds activity recorded while the member had Chat and Cowork unified turned on, split into two objects: `chat` for chat activity and `sessions` for Cowork activity.

Where Chat and Cowork unified is not available, the field is omitted from the response entirely. Its type also allows null, so the administrator's script should handle both a missing key and a null value before reading `chat` or `sessions`.